Mei is prototyping a help-desk agent for an imaginary meal-kit company during Anthropic's Agent SDK workshop. Her first attempt put made-up subscribers and their complaints together in one large file, and she is unsure whether that layout is what the tools expect.

In the workshop's freeform breakout, the `support` tool category uses two data files, `customers.json` and `tickets.json`, both dropped into `02-breakouts/freeform/data`. The people go in `customers.json`, a JSON array in this shape:

```json
[{"id": "C-...", "email": "...", "name": "...", "plan": "...", "status": "...", "notes": "..."}]
```

Every customer ID begins with the prefix `C-`. The remaining fields are `email`, `name`, `plan`, `status` and `notes`. Mei splits her file in two: each invented subscriber becomes one object in `customers.json` with a `C-` ID, and the complaints move to `tickets.json`.